**What happens when the primary model is overloaded**

If the main model in a Claude Code session is overloaded or unavailable, the turn can finish on a backup model instead. That turn runs with a cold prompt cache on the backup, and the change doesn't stick, because the primary model gets the first attempt again on the next message. The backups come from the `fallbackModel` setting, an ordered list from which Claude Code picks the next model that is available.